**Post-incident review: an API key inventory that came up short (Claude Admin API, Python SDK)**

*What happened.* A platform team in a Claude Console organization built its quarterly key inventory with the Admin API, the interface for managing members, workspaces, invites and API keys in code. The script ran this call once for each workspace ID, the default workspace included, and merged the results:

```python
import anthropic

client = anthropic.Anthropic()

api_keys = client.organization.api_keys.list(
    limit=10, status="active", workspace_id="wrkspc_01JwQvzr7rXLA5AGx3HKfFUJ"
)
for api_key in api_keys:
    print(f"{api_key.id}: {api_key.name} ({api_key.status})")
```

A key that a build pipeline used in three workspaces was absent from the report.

*First suspect, cleared.* The team assumed that `limit=10` had cut the output. It had not. In the Python SDK the `for` loop requests more pages as it needs them, and `limit` is the size of each page. One workspace with 23 active keys had all 23 printed.

*Actual cause.* Each key has a `scope` field that states where it can work. A key tied to one workspace shows `{"type": "workspace", "workspace_id": "wrkspc_..."}`. The pipeline's key showed `{"type": "organization"}`, the scope of a key that can work in several workspaces. No `workspace_id` filter returns an organization-scoped key. The team had expected the default workspace's ID to catch such keys, but that filter yields only the keys scoped to the default workspace.

*Fix.* The inventory now makes one call and omits `workspace_id`. The result covers every Developer API key that the calling credential can list:

```python
for api_key in client.organization.api_keys.list(limit=10):
    print(f"{api_key.id}: {api_key.name} ({api_key.status})")
```

*What stayed.* The filtered call remains in a per-workspace report, where its job is to show the `id`, `name` and `status` of the active keys scoped to that one workspace.